Noura needs to copy a stack trace from Claude Code that runs past the bottom of her window. Her first selection caught only a few words, and she prefers to finish the job from the keyboard.

Claude Code's fullscreen rendering, a research preview, lets her grow an existing selection with keys. Once some text is selected, holding `Shift` with the arrow keys extends it. When the selection reaches the top or bottom edge of the visible area, `Shift+↑` and `Shift+↓` scroll the viewport, so she can keep pressing `Shift+↓` past the edge until the whole trace is covered.

For tidy ends, `Shift+Home` extends the selection to the start of the current line and `Shift+End` extends it to the end. All of these shortcuts assume a selection is already active.